`/author-commerce-evals` writes its first cases against your own catalog. The command comes from the Claude Code plugin that ships with Claude for commerce, Anthropic's open-source blueprint for shopping and merchant agents, and its job is to build an eval suite, meaning a set of test cases for the agent. Those catalog-based cases are accompanied by two other parts of the suite: a runner and a replay gate for continuous integration (CI).